A data team lead is adding a second kind of agent and needs somewhere to write down what it does and how far it may reach. The openshell-policy quickstart in anthropics/claude-quickstarts calls this a profile, and it has three files:

- `policy/profiles/<name>/ceiling.yaml`, the ceiling: the most network access any session of this agent may ever hold.
- `task.md`, one paragraph on what the agent does, which the Claude reviewer reads.
- `policy.yaml`, the starting policy, which begins empty:

```yaml
network_policies: {}
```

A ceiling that is unsigned or changed since signing is not accepted, so after every edit he signs first and checks second:

```sh
make sign PROFILE=<name> KEY=<file> SIGNER=<you@corp>
make check
```

`make check` verifies each signature and proves that each profile's grants lie inside its ceiling.